The prefix in Claude API prompt caching is built from three parts of a request in a fixed order: `tools` first, `system` second and `messages` last. Caching covers that full prefix, up to and including the block designated with `cache_control`. The marked block is therefore part of the cached content along with everything that precedes it.